**Q: Why would the free cash flow lines in a DCF end up pulling from the wrong assumption rows?**

According to the dcf-model skill in Anthropic's financial-services repository, the cause is order of construction. Formulas get written first, headers are inserted afterwards, the row references shift, and the formulas end up pointing at the wrong cells, which leads to #REF! errors. The skill shows the symptom in the free cash flow (FCF) section of a discounted cash flow (DCF) model:

```
D&A:  =E29*$E$34    // Should be $E$21, but referencing wrong row
CapEx: =E29*$E$41   // Should be $E$22, but row shifted
```

Here depreciation and amortization (D&A) and capital expenditure (CapEx) multiply by the wrong assumption cells. The prescribed fix is to lock the row layout first and write formulas only after that.